**Which part of a Claude Tag token identifies your organization**

The audience, `sts.amazonaws.com`, is no help in telling whose token AWS received from Claude Tag, since it is identical for all organizations. Tokens come from the issuer `https://identity.anthropic.com/agents`. Your organization ID appears in the subject, which reads `wimse://identity.anthropic.com/org/<your organization ID>/agent/` followed by a single agent's ID (an agent being Claude's identity in one Slack channel). The portion up to and including `/agent/` is called the Subject prefix, and a role's trust policy has to require at least that much.